An OTLP endpoint that replies `429` to a batch of Claude API spans will see the delivery attempted again later, while one that replies `401` or `404` won't. The difference comes from the API's OpenTelemetry retry policy. It allows a limited number of later attempts for `408`, `429` and `5xx` statuses, as well as for timeouts, invalid addresses, and connection, TLS or DNS failures, and it leaves every other failure without a retry.